**Does the memory path change if I move my Managed Agents sandbox in-house?**

The path stays the same. Claude Managed Agents (beta) places memory stores at this location in both environment types:

```
/mnt/memory/
```

How they get there differs. In a cloud environment, Anthropic mounts the stores at that path. In a self-hosted sandbox, they are downloaded to it and kept in sync by the worker, the program you run to execute the agent's bash and file tool calls.

One platform limit applies: on Claude Platform on AWS and on Claude Models on Google Cloud (Anthropic managed), memory stores can be used only by sessions in a cloud environment.